**Q: I always thought `exp` was a hard stop. Will a Claude Tag token die at that exact second everywhere?**

Not necessarily. For the identity token that Claude Tag sends through Federated agent access, the `exp` claim falls 10 minutes (600 seconds) after the issue time. Treat it as the earliest moment the token may stop working, not as an exact cutoff, because cloud providers apply their own grace. In a verifier that you configure, such as a gateway, allow up to 60 seconds of clock skew when you check `exp`. In practice, don't count on a token working past `exp`, and don't count on it being refused at precisely that second either.